For a chemistry homework helper, a developer wants declined requests to tell her which other model to try. A colleague's logs show such a suggestion, along with two credit-related fields, but her own Claude API refusals contain none of them.

These fields live in `stop_details`, the object that describes a refusal, and each is conditional. `recommended_model` appears only when the request set `fallbacks`, the parameter for server-side fallback to another model. `fallback_credit_token` and `fallback_has_prefill_claim` are present with one of the fallback credit betas. Her requests used neither, so nothing was missing by mistake.

Once she sets `fallbacks` and sees `recommended_model`, she should read it as a hint. The original request might not be valid for the suggested model, so her retry code has to cope with that model not accepting the request as written.